**Q: My contract-review agent in Claude Managed Agents never needs the internet. Can I keep the agent toolset but drop the web tools?**

Yes. The `agent_toolset_20260401` entry in `tools` accepts a `configs` list, where you name a tool and set `enabled` to `False`. Add one entry for `web_search` and one for `web_fetch`. With the Python SDK, it looks like this:

```python
agent = client.beta.agents.create(
    name="Contract Reviewer",
    model="claude-opus-5-6",
    tools=[
        {
            "type": "agent_toolset_20260401",
            "configs": [
                {"name": "web_search", "enabled": False},
                {"name": "web_fetch", "enabled": False},
            ],
        },
    ],
)
```

Web search and web fetch are separate tools, which is why the list names both. Reviewing contracts doesn't use the web, so this agent has no need for either one. Managed Agents is in beta under the header `managed-agents-2026-04-01`.